**We already use customer-owned storage with Claude. Does that mean organization webhooks are switched on for us?**

Customer-owned storage alone doesn't give you access. Organization webhooks (beta, Claude API) deliver events about your organization to a URL you register, and your organization must have them turned on. If it doesn't, requests return a `404`.

Go through these cases in order and stop at the first one that fits:

1. HIPAA readiness is enabled: the organization can't use organization webhooks.
2. The organization can use customer-managed encryption keys: it has organization webhooks.
3. Any other organization, including one with only customer-owned storage: contact your Anthropic account team to request access.

Because order decides, an organization that matches both the first and second case can't use the feature.